**Disk space and Zoom local recording on Windows**

A full disk ends a local recording made with the Zoom Meeting SDK on Windows. The Zoom plugin's local-recording guide in Anthropic's knowledge-work-plugins repository counts disk space among its common pitfalls and recommends watching the recording status for this condition. Changes in local recording status reach the app through the listener callback shown below, and the value to look for is `Recording_DiskFull`.

```cpp
virtual void onRecordingStatus(ZOOMSDK::RecordingStatus status) override;
```